**Console Admin API key: who can provision one**

A Console Admin API key (it starts with `sk-ant-admin...`) authenticates calls to the Admin API for a Claude Console organization. It is sent in the `x-api-key` header or the `authorization: Bearer` header. Creating one requires the admin organization role. An individual Claude Console account can't create an Admin API key and must first set up an organization on the Organization settings page at `platform.claude.com/settings/organization`.